Keep refusal handling in your code even after letting Anthropic's routing pick a retry model on the Claude API. Only one model is selected, and if it declines, its refusal is what you receive. Some refusal categories lack a recommended model, and some are excluded from server-side fallback altogether. Models outside your access are removed silently, which can leave a category empty, so the refusal stands. Where the requested model has no fallback models, nothing else runs. All of this describes default routing, set with `fallbacks: "default"` under the beta `server-side-fallback-2026-07-01`.